**A child span that outlasts the request that started it**

In an OpenTelemetry trace of a Claude Managed Agents session, you may see a request's server span finish while a span beneath it continues. That is expected when the request started an agent turn: the turn sits under the request as its child and can run on afterward. Sessions are traced with one span (a single step in the trace) per Sessions API request and one per agent turn. The longer-running child is the turn span, named `anthropic.session.turn`.